An engineer who maintains an AI feature asks a colleague whether other companies saw real gains from moving to newer model releases, and whether they settled on one model or several. Copy.ai's experience, recorded in Anthropic's case study on the go-to-market AI platform, speaks to both questions. Chris Lu, Co-founder at Copy.ai, called the company an early adopter of Claude and said it had been "significantly impressed with every version Anthropic releases." In his words, "Each version of Claude has delivered more accuracy, speed, and task performance." On the second question, Copy.ai did not limit itself to one model. At the time of the case study, Lu said the company was using all Claude 3 models: Opus, Sonnet and Haiku.